# Questions from operators running Claude Code behind an LLM gateway

**Our `ANTHROPIC_BASE_URL` gateway requires `CLAUDE_CODE_DISABLE_EXPERIMENTAL_BETAS=1`. Can auto mode's server-side checks still run?**
Keep that variable and add `CLAUDE_CODE_AUTO_MODE_SERVER=1` to the shell or to user settings. If the betas variable comes from managed settings, add `CLAUDE_CODE_AUTO_MODE_SERVER=1` to managed settings as well.

**Which logged request shows what the gateway strips from the checks?**
Pull the gateway logs for the session you tested and take the first request that came in carrying `safeguards`. After a failure the session may stop including that field. Compare the request and its response as they appear on each side of the gateway.

**The upstream response itself has no `safeguard_results`. Is the gateway at fault?**
Not necessarily. Verify that the route ends at a Claude model in a format the upstream accepts. It is also possible that the checks have not yet arrived on that platform.

**Our gateway's model name contains the ID of an older model than the one it serves. Does that matter?**
Yes, and the same holds for Microsoft Foundry model names. Use Claude Code v2.1.348 or later. Before v2.1.347, checks can fail on hook-changed tool calls and on work a subagent returns, and v2.1.347 itself can fail behind some gateways.

**Can the gateway's models appear in `/model`?**
They can if the gateway exposes the Anthropic Messages format at `ANTHROPIC_BASE_URL` and `CLAUDE_CODE_ENABLE_GATEWAY_MODEL_DISCOVERY=1` is set. Claude Code then queries `/v1/models` at startup and adds what it returns. A `modelPicker` lineup with `replaceBuiltInOptions` hides those discovered models.